A technical program manager at a mobile game studio uses Asana for more than to-do items. He keeps goals current, arranges projects into sections and reassigns work between teams. Before installing anything, he wants to know whether Claude Code could help with those jobs or only with adding tasks.

The Asana plugin for Claude Code goes beyond task entry. Its marketplace listing names six key capabilities:

- task creation and management
- project tracking and status updates
- user and team organization
- goal updates
- typeahead search
- section management

The listing adds that the plugin can manage assignments and search across workspaces. His goals, sections and reassignments are therefore all covered. He would install the plugin, run `/asana-setup` for the one-time setup of his own Asana OAuth app, and then make his requests in natural language inside Claude Code.